Claude Managed Agents webhooks are a beta feature under the beta header `managed-agents-2026-04-01`. They are offered in beta on two platforms: the Claude API and Claude Platform on AWS. The feature is not eligible for zero data retention (ZDR), with one exception, which is self-hosted Managed Agents under Legacy ZDR. Sessions are stateful resources, and their transcripts persist until you delete them.